`compactBeforeNextTurn()` arrived in `@anthropic-ai/sdk` 0.127.0, and its counterpart `compact_before_next_turn()` in `anthropic` 1.7.0; later versions include them too. Both are helpers of the Claude SDK tool runner (beta), which automates the tool-calling loop, and they compact the context at a time your code chooses. They need the beta `compact-2026-09-04` in place of `compact-2026-01-12`, which is for server-side compaction. Supported models and platforms are named under Availability at `https://platform.claude.com/docs/en/build-with-claude/compaction-on-demand`.